`/claude-api migrate`, a subcommand of the `claude-api` Agent Skill, includes silent default handling for Claude Opus 4.8 and Claude Opus 4.7. When an application surfaces Claude's reasoning to its users, the subcommand opts back into thinking summarization on those two models. It does this through the `display` field of the `thinking` setting:

```text
thinking.display: "summarized"
```